**Q: Before I connect Trello to Claude: am I right that the traffic between them is encrypted?**

That matches what Trello's listing in the Claude marketplace says. In its words, "All communication between Claude and Trello is encrypted for privacy and authenticated using security best practices." So the listing makes two claims about the connection: it is encrypted, with privacy given as the reason, and it is authenticated, with security best practices given as the standard. The statement covers all communication between Claude and Trello, and it appears in the description of the Trello MCP server, the component that lets Claude work with your Trello boards, cards and tasks through natural language.